In the transcripts of a parcel-tracking agent, the developer has been describing each lookup as a markdown sentence inside the assistant's message, such as "**Called tracker** with PX-204". Arguments and replies blur into the prose and are hard to check.

Claude Platform's hillclimb report has dedicated turn roles for this. A `Turn` with role `tool_call` holds the pretty-printed arguments in `content`, and one with role `tool_result` holds the pretty-printed result. The optional `name` field can carry the tool's name. Markdown in `content` is for system, user and assistant turns.

```json
[
  { "role": "tool_call", "name": "track_parcel",
    "content": "{\n  \"parcel_id\": \"PX-204\"\n}" },
  { "role": "tool_result", "name": "track_parcel",
    "content": "{\n  \"status\": \"out for delivery\"\n}" },
  { "role": "assistant", "content": "Your parcel is **out for delivery**." }
]
```

`content` is a string in all five roles, so JSON arguments are serialized first.